**Q: What's the minimum I have to send in a request to the Anthropic API?**

Four essential fields belong in every request:

- **API key**, which identifies the request to Anthropic.
- **Model**, the name of the model to use, such as "claude-haiku-4-5".
- **Messages**, a list containing the user's input text.
- **Max tokens**, the limit on how many tokens Claude can generate. Tokens are small chunks of text: whole words, parts of words, spaces, or symbols.

None of the four is optional, so the generation limit has to be set alongside the key, the model name, and the messages. Send the request from your own server, since the API key is secret and must not appear in client-side code.